A tabletop-miniature painting coach sends Claude only the newest messages each turn. Its developer starts a 60-minute timer when a session opens and re-uploads everything when the timer fires, even in the middle of a lively chat.

The timer starts from the wrong moment. The coach relies on message threads, a Messages API beta (header `message-threads-2026-08-12`) that keeps a conversation on the server for a short time. A thread's retention limit counts from its last use: the conversation, system prompt and tools are deleted no more than 1 hour after that point. The hour is an upper bound, and a request rejected with a thread error does not change the expiry time.

A better trigger is the error itself. When a continue request returns 404 with `thread_not_found`, the app sends the full conversation, including the new messages, with `system` and `tools` and:

```json
"thread": {"type": "create"}
```